Friday's status update for a museum audio-guide writer built on the Claude API needs one number: the score from its eval, the graded test set the team uses to compare prompts. The developer opens the results file, finds a summary field near the top and is about to paste it into the update.

That aggregate field is not to be trusted on its own. The number to report is one the developer recomputes from the raw rows, where each case carries its own `grade` value. She loads the per-case rows, aggregates the `grade` values herself and compares her result with the stored summary. The reason is that aggregation code can confuse a mean with a sum, or a per-rep figure (one repeated run of a case) with a per-case figure, and these mixups produce breakthroughs that never happened.